A cost estimate that applies one percentage to cached input across all Claude models will be wrong for some of them. Three rates exist for prompt caching reads. The lowest, 2.5% of base input price, belongs to versions 5.2 and 5.1 of both Claude Fable and Claude Mythos. The middle rate, 5%, covers versions 5.6 and 5.5 of both Claude Opus and Claude Sonnet. Outside those exceptions, a cache read costs 10% of base input price.